Who enforces the controls on agents, the security team or a federated set of system designers, was a question Boris Cherny put to Ramp on Office Hours. CTO Rahul Sengottuvelu replied that the network access policies and the keys came with help from a group whose members use the agents regularly too. That group, which he credited with building the infrastructure, is Ramp's security team.